**Decision guide: which Zoom Probe SDK resource fits the question**

The partner-built Zoom plugin for Claude, found in the GitHub repository anthropics/knowledge-work-plugins, carries a Probe SDK reference map in its probe-sdk skill. The map holds names and links only, so the right next stop depends on what you need.

**Is this a core method?** Compare the name with the map's eleven, gathered from the global and class reference surfaces: `cleanup`, `diagnoseAudio`, `diagnoseVideo`, `releaseMediaStream`, `reportBasicInfo`, `reportFeatures`, `requestMediaDevicePermission`, `requestMediaDevices`, `startToDiagnose`, `stopToDiagnose` and `stopToDiagnoseVideo`. Take care with the last two, which are separate entries.

**Is this a key enum or constant?** The map names seven: `BANDWIDTH_QUALITY_LEVEL`, `BASIC_INFO_ATTR_INDEX`, `ERR_CODE`, `NETWORK_QUALITY_LEVEL`, `PROTOCOL_TYPE`, `RENDERER_TYPE` and `SUPPORTED_FEATURE_INDEX`.

**Do you need more than the name?** Go to the API reference at https://marketplacefront.zoom.us/sdk/probe/index.html, one of the map's three canonical documentation links.

**Are you new to the SDK?** The other two canonical links apply: the product docs (https://developers.zoom.us/docs/probe-sdk/) and the get-started guide (https://developers.zoom.us/docs/probe-sdk/get-started/).

**Which package do you depend on?** The npm package is `@zoom/probesdk`.

**Do you want example code?** The sample is in the GitHub repository zoom/probesdk-web.

**Are you looking for what has changed?** The Zoom Probe SDK changelog is published at https://developers.zoom.us/changelog/probe-sdk/.